Running Claude Mythos 5.2 or Claude Fable 5.2 at `high`, `xhigh` or `max` effort, the upper token-spending levels on Claude Platform, calls for a generous output allowance. The model's thinking and its visible reply are counted together against one ceiling, and that ceiling is hard, so tokens used for thinking reduce what remains for the response text. The Messages API parameter holding this ceiling is `max_tokens`, and it should be large at those effort levels.